**Worked example: recording lab results with the Timebase Historian plugin**

An engineer has a file of lab results and wants them stored in the Timebase Historian, a time series historian. The Timebase Historian plugin for Claude provides a skill for each stage of the job. In the Historian, a dataset contains tags, and a tag holds the time-series values of something measured.

1. **Establish the link.** The engineer is working in Claude Code and has not yet set up the Historian. The `connect` skill applies here, since it connects Claude Code to a Timebase Historian MCP server and is meant for adding, setting up or signing in to the Historian. If an earlier connection had stopped working, the same skill would be used to fix it.

2. **See what is already there.** With `find-tags`, the engineer learns which datasets exist and which tags are in a given one. The skill also says what a tag measures, what its units are and what its latest value is, which helps in deciding whether a suitable tag is present.

3. **Create what is missing.** Suppose no tag fits. The `manage-tags` skill adds new tags with their data type, description and units. It can also create a new dataset with its retention, or change the details of an existing tag.

4. **Load the values.** The `write-values` skill writes time-series values into existing tags, which is why the tag is created first. Lab results and values from a file are both among the kinds of data it covers, along with manual readings, values from a calculation and test data.